Starting a new project on Claude Managed Agents (beta), where Anthropic hosts stateful agents, takes an agent config, environments and tools, and a session loop. It also takes an understanding of how Agent configs, made once, differ from Sessions, made per run. A guided interview in Claude Code covers each of these and produces runnable code in your programming language. It comes from the bundled `claude-api` skill and starts with this subcommand:

```text
/claude-api managed-agents-onboard
```